Claude Mythos Preview is listed for extended thinking on one platform, the Claude API, where the status through the Messages API is available. Extended thinking is the legacy setting that gives Claude a reasoning token budget with `thinking.type: "enabled"` and `budget_tokens`. The model does not appear for this feature on either Amazon Bedrock variant, Claude Platform on AWS, either Claude Models on Google Cloud offering, or Microsoft Foundry hosted on Azure or on Anthropic.